The **Scheduled tasks** toggle lets Owners on Team and Enterprise plans turn off scheduled tasks for all members of their organization. It is located at **Organization settings > Capabilities > Remote sessions**. With the toggle off, existing scheduled tasks stop running and members can't create new ones. This includes Claude Code cloud scheduled tasks, the research preview feature formerly called routines.